Leave the old agent's resource block in place until its deployments have moved off it; otherwise the Anthropic Terraform provider's destroy of that agent archives them permanently. The safe sequence:

1. Declare the new agent.
2. Repoint every deployment at it.
3. Switch off the old agent's deletion protection, then apply.
4. Once that succeeds, delete the old block and apply a second time.

The repointing in step 2 happens in each deployment's `agent` argument, including its `version` if one is set.